**Call IDs in async tools sessions**

The call ID links a tool result to its call in a Claude Managed Agents (beta) session with async tools, which allow the agent to work and respond while tools run. Stream position can't serve that purpose, because unrelated events may arrive between a call's event and its result event. A client that assumes the result directly follows the call needs to switch to matching by ID.